A workspace created through the public beta Anthropic Terraform provider with no residency settings gets `"us"` as its `workspace_geo`, the region for workspace data storage. Its `allowed_inference_geos` is `"unrestricted"`, which allows all geos, and its `default_inference_geo`, used when requests omit the parameter, is `"global"`. These are the defaults for the `data_residency` argument of `anthropic_beta_workspace`. If the argument was set and is later deleted from the configuration, the current value stays in place.